# Incident review: stalls in a Claude API deployment agent

**Symptom.** Most sessions with the deployment agent finished at a normal pace, while a handful took far longer.

**First proposal, declined.** An engineer suggested hedged requests everywhere, meaning a second attempt launched when a task reaches a deadline. Slow outliers need a diagnosis before a lever, because the causes differ:

| Cause | Levers |
|---|---|
| Long work | Limits and signals |
| Variance | Hedged requests |
| Stalls | Retry settings, rate-limit headroom, compaction off the user's path |

A hedge adds a second attempt's cost for each task that reaches the deadline. A hard limit has its own price, since a stop that fires costs an answer.

**Findings and actions.**

1. *Compaction, which shrinks a long history, ran while users waited.* It was a stall, so it moves off the user's path.
2. *Status lookups ran one at a time between Claude calls.* They are independent and read-only, so they will run concurrently, start as they finish streaming, use a cache for repeats, and carry timeouts. The rollout tool has side effects and a required order, so it stays out of this change. Near-instant tools are skipped as well.
3. *The custom build tool takes minutes.* Async tools are the lever for that case. The build has side effects and must precede the rollout, so its output needs safe handling.

**Considered and rejected.** The growing conversation is uploaded again on every call, which normally points to message threads on top of prompt caching. This agent needs compaction, and message threads don't suit such a workload. The same exclusion covers workloads that need context editing, code that rewrites history, and one-call tasks.